Set Up Slack Channel (POST `/v1/organizations/claude_tag/slack_channels`), a beta Claude API endpoint for Claude Tag, depends on a confirmation that comes before any setup. Claude's Slack app checks three things with Slack: that the channel is in the workspace, that it is not archived, and that it is visible to the app. A channel that fails this confirmation is answered with 404.